**What counts as evidence when I flag a problem in an eval for a Claude API integration? Is "the grader seems off" enough?**

That note has nothing to anchor it. A finding in an eval audit should cite where the problem shows, and four kinds of reference do the job:

- the **file**
- the **function**
- the **case ID**
- the **transcript line**

Choose whichever fits. A scoring bug in the grader, which is code you can read end to end, points to a file or function. A doubtful expected answer points to a case ID. Something visible only in a run points to a transcript line. With one of these attached, the author can look at exactly what you saw.